30-day retention for a workspace is an option for organizations with Legacy zero data retention (Legacy ZDR) that are waiting on an Enterprise Frontier Safeguards (beta) decision. In that workspace Anthropic retains prompts and responses. The option matters because, unless the organization already has an exemption, Covered Models (the models that require data retention) are usable during the wait only with data retention. Approval doesn't reset the setting: it remains on until you change it on the Claude Console's Data retention page.